The pre-flight checklist in the pull request template of anthropics/claude-code-playground opens with a rule about models. An entry, meaning one of the setups, skills or demos added to this Anthropic DevRel repository, has to rely on public models only. The rule covers mentions as well as use, so an unreleased model cannot be named in an entry even when the entry never calls it. The checkbox in `.github/pull_request_template.md` reads:

```markdown
- [ ] Public models only; nothing unreleased is used or mentioned
```